The head of clinical development at a sponsor company wants the data examined partway through a trial and asks whether she may see the results herself. Under section 9.4.6 of the clinical-trial-protocol skill in Anthropic's life-sciences repository, she may not. When interim analyses are planned, they are conducted by the DSMB, the data and safety monitoring board. The investigators and the sponsor remain blinded. The DSMB's output is a recommendation to continue, modify or terminate the trial. The protocol also states the purpose, timing and number of these analyses. If the trial does stop early, the skill requires three things to be reported: the reason for stopping, the results, and the analyses that were conducted.